`anthropic.ToolUseBlock` is the content block in which Claude requests a tool call in the Anthropic Go SDK. `block.Name` selects the tool, `variant.JSON.Input.Raw()` supplies the JSON input to decode, and `anthropic.NewToolResultBlock` wraps the output using `block.ID`. `GetCoordinates` is the application's own function, and `toolResults` is a `[]anthropic.ContentBlockParamUnion`:

```go
switch variant := block.AsAny().(type) {
case anthropic.ToolUseBlock:
	if block.Name == "get_coordinates" {
		var input struct {
			Location string `json:"location"`
		}
		if err := json.Unmarshal([]byte(variant.JSON.Input.Raw()), &input); err != nil {
			panic(err)
		}
		b, _ := json.Marshal(GetCoordinates(input.Location))
		toolResults = append(toolResults, anthropic.NewToolResultBlock(block.ID, string(b), false))
	}
}
```